**When the organization conflict has no matching profile**

The description `This organization already has an active connection` comes with `user_profile_already_linked` in Claude Platform OAuth linked billing (beta) and means the selected Claude organization is connected through another of the app's user profiles. Sometimes none of this customer's profiles shows as **Linked**. The person might then have selected an organization belonging to another of the developer's customers. Send them to approve again, with a request to check which organization they select.